**Some of my transcripts are long. Can I fetch messages a page at a time?**

You can, with two options of `getSessionMessages()` in the TypeScript Agent SDK. `options.limit` caps how many messages are returned, and `options.offset` says how many messages to skip from the start. Skipping 20 and limiting to 20 gives you the second page of twenty:

```typescript
import { getSessionMessages } from "@anthropic-ai/claude-agent-sdk";

const page = await getSessionMessages(sessionId, {
  dir: "/path/to/project",
  limit: 20,
  offset: 20
});
```

Here `sessionId` is the UUID of the session to read. The `dir` option names the project directory in which to find that session; if you omit it, the function searches all projects. All three options default to `undefined`.